**Filling in a model dropdown for Claude Managed Agents. Exact Opus and Sonnet IDs, please.**

Claude Managed Agents (beta) supports seven Opus models and four Sonnet models.

Opus:
- `claude-opus-5-6`
- `claude-opus-5-5`
- `claude-opus-5`
- `claude-opus-4-8`
- `claude-opus-4-7`
- `claude-opus-4-6`
- `claude-opus-4-5-20251101`

Sonnet:
- `claude-sonnet-5-6`
- `claude-sonnet-5-5`
- `claude-sonnet-5`
- `claude-sonnet-4-6`

Copy `claude-opus-4-5-20251101` in full, because it is the only ID among these eleven with a date suffix. The two families don't mirror each other in the 4.x range: Opus has four supported entries there, while `claude-sonnet-4-6` is the single Sonnet one. Fable, Mythos and Haiku models are also supported if the dropdown should cover more families.